# A Top-to-Bottom Tour of the DCF Sheet

This tour follows the main worksheet that the dcf-model skill in Anthropic's financial-services repository has Claude produce for a discounted cash flow (DCF) valuation. The sheet has six sections.

**Header.** The first rows carry the title "[Company Name] DCF Model" and a line with ticker, date and year end. Row 4 holds the case selector cell, where 1 means Bear, 2 means Base and 3 means Bull. Row 5 uses a formula to display the name of the chosen case.

**Market Data.** Current stock price, shares outstanding, market cap and net debt are listed next. Market cap is a formula, and net debt is labelled net cash if it is negative. Nothing here depends on the selected case.

**DCF Scenario Assumptions.** Bear, Base and Bull each get a separate block laid out horizontally across the projection years. A block consists of a section header, a column header row (FY1, FY2, etc.) and data rows for Revenue Growth %, EBIT Margin %, Tax Rate %, D&A % of Revenue, CapEx % of Revenue, NWC Change % of ΔRevenue, Terminal Growth Rate and WACC (weighted average cost of capital).

**Historical & Projected Financials** and **Free Cash Flow Build** come fourth and fifth.

**Discounting & Valuation.** Five years of unlevered free cash flow (FCF) are discounted at periods of 0.5, 1.5, 2.5, 3.5 and 4.5, each with a discount factor and present value (PV). Terminal FCF, terminal value and PV of terminal value follow. The summary combines the sum of PV FCFs with PV terminal value into enterprise value, deducts net debt to give equity value, and closes with shares outstanding, implied price per share, current stock price and implied upside/(downside).